**Q: I return `"ask"` from my `PreModelSwitch` hook so the user confirms model changes, but `set_model` requests just get refused with no prompt. What's wrong?**

Nothing is broken. In the TypeScript Agent SDK, a `PreModelSwitch` hook sets `permissionDecision` inside `hookSpecificOutput`: `"allow"` lets the model switch proceed, `"deny"` cancels it, and `"ask"` asks the user to confirm. That confirmation prompt appears only for `/model` in an interactive session. All other surfaces, `set_model` requests among them, handle `"ask"` as a refusal.

To let a `set_model` switch through, return `"allow"`. You can add an optional `permissionDecisionReason` string:

```typescript
return {
  hookSpecificOutput: {
    hookEventName: "PreModelSwitch",
    permissionDecision: "allow",
    permissionDecisionReason: "Requested by the application.",
  },
};
```